**Reading tunnel logs on Kubernetes**

Pulling logs from a Helm deployment of a Claude Enterprise MCP tunnel takes three pieces of information: a namespace, a pod selector, and a container. The namespace is `mcp-tunnel`, unless your install carries a different name, in which case you substitute that name throughout all steps and commands. The selector is the label `app.kubernetes.io/component=gateway`. The container is `-c tunnel-client` for the tunnel client or `-c mcp-proxy` for the proxy. This example prints the tunnel client's last 15 minutes:

```bash
kubectl -n mcp-tunnel logs -l app.kubernetes.io/component=gateway -c tunnel-client --prefix --tail=-1 --since=15m
```

A research preview tunnel must be on release 3.0.0 or newer.